Suppose a saved conversation moves from one account to a second, unlinked account, which sends it to the API with the original thinking blocks included. If Claude Sonnet 5.5 produced those blocks, the rule published on September 28, 2026, applied: the call went through, but the API removed the blocks first, so the model never saw them. A linked account would have been able to use them, and blocks from earlier models weren't affected at all. This behavior is the account restriction on Claude Sonnet 5.5 thinking blocks.